**Handoff memo: what our coding agent must not rewrite**

You are taking over an agent that calls Claude Fable 5.2 through the Claude API. That model has preserved thinking: a `thinking` block stays valid only if the `system` prompt, the `tools` and the messages before it come back as they were sent. Four situations will come up.

**New instructions arrive in the middle of a task.** Leave the top-level `system` prompt alone, since re-rendering it is an edit. Look at the API's mid-conversation system messages, which use `role: "system"` and `clear_at`. Injecting a per-turn reminder and stripping it afterwards also counts as an edit.

**The toolset changes.** Mid-conversation tool changes use `tool_addition` and `tool_removal`. Defining a tool inside a message is still in beta as `inline-tools-2026-09-15`. Without it, a same-name change to a tool definition has no natural append-only form.

**The context gets long.** Truncating or compacting on our side rewrites earlier turns and costs the reasoning after the edit. The check honours server-side compaction and context-management shapes, one of which is on-demand compaction, the `compact-2026-09-04` beta.

**The router switches models.** This is a different kind of loss. An untouched history still has to pass a separate check on whether the current model can read each block. When a conversation reaches a model that cannot read its earlier thinking, you will see `model_binding_mismatch`. In our migration report, those cases belong under "Reasoning lost by routing", a part of its own. Write down which turns were affected and which routing decision you recommend.